One reminder per gap in any 7-day period is the ceiling for notifying the owners of compliance gaps in Anthropic's regulatory-legal plugin. Where the Slack MCP has not been configured, no Slack message goes out at all, and the matter is flagged in the status report of open gaps instead. Both limits are set by gap-surfacer, the plugin's gap-tracking skill in the claude-for-legal GitHub repository.